The `model:` argument of `LanguageModelSession` settles which model answers in an app that uses Claude for Foundation Models, the beta Swift package bringing Claude to Apple's Foundation Models framework. The app determines when to use Claude and when to use Apple's on-device model, session by session. To use Claude, pass a `ClaudeLanguageModel`, the package's entry point (`auth` is your credential value):

```swift
let model = ClaudeLanguageModel(name: .sonnet5, auth: auth)
let session = LanguageModelSession(model: model)
```

A session meant for on-device work is given Apple's model in that position.